A developer reviewing his team's remote approval bot for Claude Code has two questions. Could the blanking of secrets hide where a command sends data? And why does one argument name in a message differ from the real input?

The bot is a Claude Code channel, an MCP server using permission relay. Claude Code v2.1.234 or later masks recognizable credential tokens as `[REDACTED]` in `description` and `input_preview`. It never masks a span that contains shell syntax, path characters, or URL characters, so a mask can't hide the command, file path, or destination being approved. Masking does apply to key names inside `input_preview` as well as their values, so a displayed key name may not match the key name in the input.

Channels are in research preview, and Team and Enterprise organizations must explicitly enable them.